To stay free to move among AWS offerings while still switching effort mid-conversation, an application has exactly two models to choose from: Claude Opus 5.5 or Claude Fable 5.1. Every other model misses at least one route. Claude Sonnet 5.6, for instance, is listed on Claude Platform on AWS and Amazon Bedrock (`bedrock-runtime`) but not on Amazon Bedrock. The reason is that those three routes keep independent lists for per-message effort, which is in beta on the Messages API.